AWS customers have three routes on which a Claude SDK can retry refusals: Amazon Bedrock, Amazon Bedrock (bedrock-runtime) and Claude Platform on AWS. Google Cloud has two, Claude Models on Google Cloud in its Anthropic managed and Google managed forms. Microsoft Foundry and the Claude API complete the set. On all seven platforms the capability, called client-side fallback, carries beta status.